**Already-proven domains at publishing time (Linked billing)**

Already-proven domains of an organization count when it publishes a Linked billing app in the Claude Platform OAuth beta. If they cover the homepage and each redirect URI that isn't local (local means on `localhost`, `127.0.0.1` or `[::1]`), the Claude Console omits the **Prove your domain** step. In that case the redirect URIs are also free to be on domains other than the homepage's.